Before connecting Stripe to Claude Tag so Claude can answer billing and subscription questions, an admin has to decide which key to hand over. The account's full secret key is the wrong choice. The recommended credential grants read-only permissions on Stripe resources, and the key type to create in Stripe for that purpose is a restricted key.